Whether a Claude Tag Bundle gives write access or read-only access to a repository depends on which of two lists names it. For write access, the list is `repositories`, written `Repositories` in C# and Go. For read-only access, it is `read_only_repositories`, which C# and Go write as `ReadOnlyRepositories` and which Java and PHP write as `readOnlyRepositories`. The Claude Tag API that exposes these lists is a beta limited to Claude Enterprise organizations.